**We just finished express admin setup for our Claude connector and it worked once for me. What else should succeed before we ship?**

Express admin setup is the Enterprise Managed Auth flow (auto-connect, on Claude Team and Enterprise plans) in which an administrator clicks **Connect** and Claude sends the trusted issuer to your setup endpoint. One good run isn't enough. Check three behaviors:

- An administrator gets a passing connection test with each kind of issuer, identity provider-issued and Claude-issued.
- Every redirect back to Claude carries `iss`, as your authorization server's metadata advertises.
- Running the setup with a different issuer replaces the workspace's current issuers.

The connection test is the **Test connection** button under **Connection status**. When these pass, test the requests that your server has to refuse.